The lone IT generalist at a regional nonprofit is preparing Claude Desktop on third-party (3P) for a staff of forty. The organization's models run on Microsoft Foundry, and he wants the shortest correct set of provider rules, including whether a Microsoft login host belongs in it.

Microsoft Foundry involves two hosts:

- `<resource>.services.ai.azure.com` handles model inference, with the Foundry resource name in place of `<resource>`. If `inferenceFoundryBaseUrl` is set, the host of that URL replaces it.
- `login.microsoftonline.com` handles Entra ID auth and is needed for interactive sign-in only.

His staff will sign in interactively, so he allows both on the perimeter firewall by hostname, over HTTPS on port 443. A deployment without interactive sign-in wouldn't need the login host for this provider. These rules cover only Foundry: devices that use the standard installer must also reach `downloads.claude.ai`, whatever their settings are.